What remains disputed or unknown has its own place in a summary from the research-agent demo. Disagreements between sources, information that couldn't be verified and topics needing more research go under Contradictions and Uncertainties. Questions that couldn't be answered, areas with limited information and recommended follow-up research go under Knowledge Gaps. Both headings come from the demo's `/summarize` slash command in Anthropic's GitHub repository anthropics/claude-agent-sdk-demos.